**Q: What does the Claude for Manufacturing config profile actually consist of?**

It has two artifacts, both Markdown files.

The first is the `## Plant context` block. It is stored in the file at `profile_path`, which `plant_setup.py find` locates, and it is kept on the private `Plant setup: <company>` page. Every skill in the plugin reads it at run time by heading match.

The second is the `## Plant rates` block. It is stored in the file at `rates_path` and kept on the private `Plant rates: <company>` page. Its readers are the skills that price, and they read it according to `shared/secret-config.md`.